The Claude Code ROI guide in Anthropic's claude-code-monitoring-guide repository measures Claude Code's impact on MTTR for bug fixes, calculated as average bug resolution time. Its pseudocode joins Jira bug-resolution data with Claude Code usage, flagged by prompts containing "bug" or "fix" or by session issue IDs matching the bug data. The improvement ratio is MTTR without Claude divided by MTTR with Claude.

```
bugData = loadFromJira("bugs_resolved.csv")
claudeUsageForBugs = filter(
  claude_code.user_prompt contains "bug" OR 
  claude_code.user_prompt contains "fix" OR
  claude_code.session metadata.issue_id in bugData.issueIds,
  group by (developerId, issue_id)
)
improvementRatio = mttrWithoutClaude / mttrWithClaude
```